**`type` refused by `confirm`: the exact message**

`type` is the text-entry tool of the computer toolset, which is in beta in the Claude Python and TypeScript SDKs. When your approval callable `confirm` refuses a `type` call, Claude reads:

`The user did not grant permission to run 'type'. Do not retry it unless the user asks you to.`

The refusal is delivered as an error result for that call. It isn't fatal, and the run continues afterward. Refusals of other computer tools also produce an error result and leave the run going.